Consider a Messages API request that asks Claude to write a final summary, where the developer wants no tool to be called during that turn. Anthropic added a setting for this on February 27, 2025, which blocked every tool call. The developer selects it through the `tool_choice` parameter, and the option is named `none`.